A team that wants to tune spending against answer quality per request, for instance simple lookups versus hard analysis, can let Claude 4.6+ models think adaptively and vary the effort level. Adaptive thinking means Claude chooses when and how much to reason. The Claude API Java SDK names five levels under `OutputConfig.Effort`, running `LOW`, `MEDIUM`, `HIGH`, `XHIGH`, `MAX`, and pairs them with `ThinkingConfigAdaptive`.

```java
MessageCreateParams params = MessageCreateParams.builder()
    .model("claude-opus-5-6")
    .maxTokens(16000L)
    .thinking(ThinkingConfigAdaptive.builder().build())
    .outputConfig(OutputConfig.builder().effort(OutputConfig.Effort.MAX).build())
    .addUserMessage("Compare these two caching designs.")
    .build();
```